An engineering manager keeps a spreadsheet of the coding assistants her teams have set up, and it is out of date within a week because people forget to add rows.

She can build the list from the Claude API's compliance activity feed, which records a `ccr_agent_created` activity when a Claude Code agent is created:

```
GET /v1/compliance/activities?activity_types[]=ccr_agent_created
```

Three fields identify the agent. `agent_id` is a `cagt_…` identifier such as "cagt_01HX...". `display_name` is the name the agent had at creation time, so it may differ from what people see today. `slug` is the agent's URL-safe identifier, unique within the organization. Keying her rows on `agent_id` lets her match them to `ccr_agent_deleted` activities, which carry the same field. A page can hold fewer than `limit` activities while more remain, so her script keeps paging until `has_more` is `false`.